The Valuation Reviewer managed-agent template in Anthropic's anthropics/financial-services repository treats valuation packages provided by a GP (general partner) as untrusted. It handles them with three-tier isolation. The tiers are `package-reader`, `valuation-runner` / Orchestrator, and `publisher`. Of the three, only `package-reader` touches the untrusted documents; neither `valuation-runner` / Orchestrator nor `publisher` does.